**When is it safe to forward queued chat messages?**

*Our chat UI lets people keep typing while a Claude Messages API agent works with async tools, server tools, and MCP. I buffer their text. What's the condition for flushing it?*

Flush once a response leaves nothing unfinished among three things: a server tool call, an MCP connector call, and a run of Claude's code under programmatic tool calling. While any of them is unfinished, the `user` message can contain only `tool_result` blocks, so the typed text stays in your buffer.

A server tool or MCP connector call is unfinished when its `server_tool_use` or `mcp_tool_use` block has no later block in the response with its `id` as `tool_use_id`. A `tool_use` block whose `caller` field names code execution is a call from Claude's code, which is waiting for your final result.